An agent that plans menus for a catering company has outgrown working alone. The developer wants it to pass ingredient costing to helpers, and his first draft in Terraform puts `subagents` straight under `multiagent`. One level is missing.

In the Anthropic Terraform provider, the `multiagent` argument of an agent (`anthropic_beta_agent`, a beta type for Claude Managed Agents) takes an object with a single key, which is a dated type name. The settings sit inside that key:

```hcl
multiagent = {
  multiagent_20261001 = {
    subagents = { enabled = { predefined_agents = [{ self = {} }] } }
  }
}
```

The `multiagent_20261001` type has three settings: `subagents` for handing work to other agents, `workflows` for starting workflow runs, and `advisor` for consulting an advisor model. All three go at the same level. The `{ self = {} }` entry here lets the planner delegate to copies of itself.